**What filters did the Compliance API's remote session list gain recently?**

*I want fewer results per call, ideally by project or by time.*

Both options were added in late 2026.

By project: on November 30, 2026, a `project_ids[]` filter arrived that returns the sessions of the projects you name. It takes only IDs of projects in the new projects experience, the ones starting with `chan_`, so classic project IDs don't belong there. That coverage was in beta for Claude Enterprise organizations.

By time: on December 3, 2026, the list became able to return only sessions with activity since a given time. Send `order_by=updated_at` together with one of these parameters:

```
updated_at.gte
updated_at.gt
```

The time option suits polling for sessions with new activity.